The Faraday connector, which lets Claude operate an account on the Faraday customer context platform, lists tools beyond its `create_*` set. They include:

```
archive_resource
archive_use_case
delete_resource
delete_upload
delete_webhook_endpoint
force_update_resource
get_account
```

Under the connector's naming convention, `delete_*` tools are write tools that change the user's Faraday account, and `get_*` tools such as `get_account` are read tools that return configuration and statistics.